A wedding photographer named Ines is at a venue with only her phone. She wants Claude to open a few florists' sites and note their availability, and she wonders whether that kind of web navigation belongs only to her studio computer.

It doesn't, with one condition. The browser built into the Claude Desktop app is also available in Claude Cowork on web and mobile when the desktop app is online. If Ines left Claude Desktop open and online at the studio, she can describe the task in Claude for iOS or Android and Claude can use that built-in browser. With the desktop app offline, the built-in browser isn't available to her phone. Cowork on web and mobile is offered on Pro, Max, Ultra and Team plans (in beta on Team), and on Enterprise plans when an owner enables it.